A marketing coordinator wants a competitor roundup he just built in Cowork to run on a schedule. He types a slash, scrolls the list of commands and can't find the scheduling command he used before.

Claude Desktop v3.6556.1 (2026-10-22) removed `/schedule` from Cowork's slash menu, so it no longer appears in that list. Scheduling itself remained. Typing `/schedule` was changed to fill in a request to schedule the task, the same way the Schedule button does.

That leaves him two routes to the same result. He can click the Schedule button, or type `/schedule` in full even though the menu doesn't offer it. Either way, Cowork fills in a request to schedule the roundup.